Priya opened a pull request that refactors a payments module, and in the same branch she edited her repository's review instructions to limit minor comments. The automated review came back with as many nits as ever, as if her edit didn't exist.

For Code Review, it effectively doesn't exist yet. Code Review takes `REVIEW.md`, the file of review-only instructions, from the pull request's base branch or from the default branch. It never takes it from the pull request's own changes. An edit sitting in Priya's feature branch has no effect on how that branch is reviewed.

To change review behavior, she merges the `REVIEW.md` change first, for example as a small separate pull request. Once it is on the branch that Code Review reads from, reviews use the new wording. For a nit cap like hers, that branch should be a protected default branch.